`context.notify(message, { type, priority })` sends a notification from an action handler, the TypeScript function behind a one-click chat action in the email-agent demo (`anthropics/claude-agent-sdk-demos`). The urgent-support action chooses the options by outcome: `type: "warning"` with `priority: "high"` when it finds urgent emails, and `type: "info"` with `priority: "normal"` when it finds none.

```typescript
context.notify(summaryMsg, {
  type: urgentEmails.length > 0 ? "warning" : "info",
  priority: urgentEmails.length > 0 ? "high" : "normal"
});
```